Two to three business days is the typical wait after an organization sends Anthropic its identifiers for the remote Microsoft 365 connector in Claude Desktop on 3P. The message goes by email to the Anthropic representative or through a support ticket, and it carries the Entra Directory (tenant) ID along with the Application (client) ID of the registered desktop client app. Anthropic needs both because it maintains an allowlist of the tenant and client IDs permitted to call the connector service.